AWS credentials take the place of a Compliance API key when a Claude Platform on AWS customer checks whether Anthropic personnel viewed its data. Every request must be signed with them and sent over HTTPS. Before signing, the request looks like this, where `{region}` stands for a region that one of your workspaces is in:

```http
GET /v1/compliance/activities
Host: aws-external-anthropic.{region}.api.aws
anthropic-version: 2023-06-01
```

This call reads the Compliance API Activity Feed.